The Cube is a data and AI project at Cox Communications, the family-owned US cable provider. Eric Pace, Cox's Head of AI, described it in a Q&A with Anthropic published June 25, 2026, as "a six-layer set of data and AI-generated inferences about customer behavior." He said The Cube is built on top of the classic machine learning and data science that Cox already had.